**Cheat sheet, please: which switches between Claude Fable 5.2 and the Opus models keep the reasoning so far?**

It depends on direction and on the Opus version. Thinking blocks, which hold the model's earlier reasoning, carry over like this:

- Claude Opus 5.5 to Claude Fable 5.2: kept.
- Claude Fable 5.2 to Claude Opus 5.6: kept.
- Claude Opus 5.6 to Claude Fable 5.2: dropped.
- Claude Fable 5.2 to Claude Opus 5.5: dropped.

The two Opus models behave as mirror images, so a rule learned on one is wrong for the other. On a switch from Claude Opus 5.6 to Claude Fable 5.2, the API removes the blocks without returning an error. A Claude Opus 5.6 conversation that needs its earlier reasoning should therefore be finished on Claude Opus 5.6.